A service account left at the default organization role, `developer`, can't give a federated Terraform run control of organization resources on the Claude API. For the Anthropic Terraform provider to manage them through a Workload Identity Federation profile, two things must hold together: the targeted account has `organization_role` set to `admin`, and the profile's rule grants the `org:admin` scope. That rule is made in the Claude Console, and the documented permissions and constraints still limit what the profile can do.